**Transcription Bot (Zoom Meeting SDK for Linux)**

The Transcription Bot is Scenario 1 in the Meeting SDK Linux guide of the Zoom plugin, a partner-built Claude plugin in Anthropic's `knowledge-work-plugins` repository. Its goal is to join meetings and transcribe conversations in real time. Once a meeting starts, the bot authenticates and joins through the Meeting SDK and starts raw recording. It then receives an audio stream in PCM format at 32kHz through the `onMixedAudioRawDataReceived` callback, passes that audio to a transcription service, and stores the resulting transcript.